**Q: I have limited time to demo a shopping agent to my boss. The Claude for commerce backend interface covers catalog, cart, preferences, orders, policy, fulfillment... do I really have to build all of that before anything runs?**

Not for a pilot. In the Claude for commerce blueprint, the backend interface is the single layer through which the shopping agent reaches your services, and a pilot can leave most of it unfinished. Implement search and product details, and stub the rest.

For systems your store doesn't have at all, the blueprint offers configuration flags that switch them off, which removes their tools and prompt lines. When you move on to the stubbed parts, the backend guide in the repository at github.com/anthropics/commerce-agents covers topics such as checkout hand-off and products with options.